**Listing what's attached to a Managed Agents session in Java: how do I tell files from repos and read their IDs?**

Call the beta method `client.beta().sessions().resources().list(session.id())` in the Anthropic Java SDK and loop over `.data()`. Each entry is a discriminated union, a wrapper holding one of several resource variants. Test which variant you have, unwrap it, and then read `id()` and `_type()` from the unwrapped object. Use `isFile()` with `asFile()` for files, and `isGitHubRepository()` with `asGitHubRepository()` for GitHub repositories:

```java
var listed = client.beta().sessions().resources().list(session.id());
for (var entry : listed.data()) {
    if (entry.isFile()) {
        var fileResource = entry.asFile();
        System.out.println(fileResource.id() + " " + fileResource._type());
    } else if (entry.isGitHubRepository()) {
        var repoResource = entry.asGitHubRepository();
        System.out.println(repoResource.id() + " " + repoResource._type());
    }
}
```